**`auto` mode and critical-path removals in Claude Code**

`auto` mode handles a critical-path removal (a dangerous delete such as `rm -rf ~`) that its classifier model doesn't decide by prompting you in the terminal, with a time limit. Where that permission prompt isn't available, Claude Code denies the command. That covers everything outside the terminal: the VS Code extension's chat panel, the Desktop app, a `-p` run, and an Agent SDK session. It also covers an in-process teammate and a subagent started in the background. The denial outside the terminal applies from Claude Code v2.1.281 onward.